Baseline noise does work in several rules of a measured latency search, which tests many latency changes to a Claude API workload on an eval. It is the gap between two side-by-side runs of the current setup. A quality point estimate within the noise of the quality bar earns another pass. A cost per task within the noise of the cost limit counts as within that limit. The margin for dropping a configuration in the quick first pass can be, for example, the quality noise plus a few points.